**When a self-hosted Claude Managed Agents upgrade needs no backup**

One kind of self-hosted Claude Managed Agents upgrade lets you omit both the backup and the release-specific "From" changes that larger upgrades require. On Kubernetes, it also lets the servers stay up throughout. Compare the old and new version numbers to recognize it: if the first two match and only the third differs, the new version is a patch release, which carries no database schema migration.